**Q: Why does my mod's diff block show up as plain raw text in VS Code, with no highlighting or line numbers?**

The Claude Code VS Code extension ignores the props that would format it. On a `Code` element in the tree a mod's `ui.render` hook returns, the extension ignores `language`, `path`, `startLine`, `format` and `wrap`, and it draws the element as if you had left them out.

That has two visible effects. Code draws without colors or line numbers, and a block with `format: 'diff'` shows the diff's raw text. Because `wrap` is ignored too, whatever you set there has no effect in VS Code. If a particular line number matters to the reader, state it in a nearby `Text` element instead of depending on `startLine`.